**Why would I need the code execution tool just to use an Agent Skill? My Claude Messages API request isn't asking for any code.**

The tool supplies the place where the Skill runs. In the Messages API, Agent Skills run in the code execution tool's container, so a request that uses Skills has to include that tool, whatever the user is asking for. Skills are filesystem-based, and Claude reads a Skill's `SKILL.md` instructions from the filesystem using bash once the Skill is triggered.

Such a request therefore needs two things. It includes the code execution tool, and it lists every Skill in `container.skills`, identifying each one by its `type` and its `skill_id`.